Two gyms use the same workout-programming agent, and the founder wants evidence that the credential handed to one gym's sandbox cannot charge the other, and that an old credential dies once it is replaced.

Linked billing, part of Claude Platform OAuth (a Beta Service), ties each customer's Claude organization to one of your user profiles and issues an OAuth access token for that customer. Two experiments confirm the token's limits.

First, send a request with gym A's token while naming gym B's user profile. The expected response is `400 invalid_request_error`.

Second, refresh gym A's tokens, keep the earlier access token, wait a few minutes, and send a request with it. The expected response is `401 authentication_error`. The wait matters, because the earlier token stops working within a few minutes of the refresh rather than at a guaranteed instant.